**The `failed` flag in Python computer use processing**

The `failed` flag records whether an action from Claude Platform's computer use toolset (`computer_toolset_20260801`) has already gone wrong this turn. It starts as `False`. An exception from your dispatcher, `handle_computer_action`, produces an error result and sets it to `True`, after which later blocks get the not-executed text.

```python
NOT_EXECUTED = "Not executed: an earlier computer action in this turn failed."


def process_tool_calls(response):
    tool_results = []
    failed = False
    for block in response.content:
        if block.type != "tool_use" or block.toolset_name != "computer":
            continue
        result = {
            "type": "tool_result",
            "tool_use_id": block.id,
            "toolset_name": "computer",
        }
        if failed:
            result["content"] = NOT_EXECUTED
            result["is_error"] = True
        else:
            try:
                result["content"] = handle_computer_action(block.name, block.input)
            except Exception as err:
                result["content"] = f"Error: {err}"
                result["is_error"] = True
                failed = True
        tool_results.append(result)
    return tool_results
```